**A minimal Python request that has Claude read a URL**

*First day with the Anthropic Python SDK. What does a working Messages API call look like if I want Claude to read a webpage?*

Put the URL in a user message and add the web fetch tool:

```python
client = anthropic.Anthropic()

response = client.messages.create(
    model="claude-opus-5-6",
    max_tokens=4096,
    messages=[
        {
            "role": "user",
            "content": "Please analyze the content at https://example.com/article",
        }
    ],
    tools=[{"type": "web_fetch_20250910", "name": "web_fetch", "max_uses": 5}],
)
print(response)
```

That is basic fetch, with `max_uses` capping the turn at five fetches. To get dynamic filtering, where Claude runs code to trim the content before it enters context, replace the tool entry with `{"type": "web_fetch_20260318", "name": "web_fetch"}`. Web fetch is a server tool, so the API performs the retrieval during the request and you don't run the fetch yourself.